`allowedProviders` is a Claude Code setting that, set to `["anthropic"]` in endpoint-managed settings (managed settings deployed to computers), makes Claude Code refuse to start on a cloud provider or a gateway. It is a recommended key for Claude Enterprise organizations using the HIPAA configuration.

```json
{
  "allowedProviders": ["anthropic"]
}
```

Enforcement requires Claude Code v2.1.285 or later, because older versions ignore the key. Placement matters too: if `allowedProviders` appears only in server-managed settings, a developer can still start Claude Code on a cloud provider or gateway, so it must also be set in endpoint-managed settings.